**We strip thinking from the kept turns when we compact client-side on Claude Fable 5.1. It's fine until the process restarts, and then we get thinking mismatches. What are we missing?**

Most likely the restart rebuilds the transcript from a store that still holds the thinking, so the stripped blocks come back. Fable 5.1 has preserved thinking, so the Claude API checks thinking blocks against the history as sent. Make the strip a deterministic function of the stored compacted transcript: every assistant turn older than the compaction boundary goes out without thinking. Then the same bytes go out on each later request and after a restart. If your harness re-derives the transcript from a store that keeps the thinking, it needs a recorded marker to reach the same result.